**How to Page Through All Workspaces in the Claude API**

List Workspaces (`GET /v1/organizations/workspaces`, part of the Claude API's beta organization API) uses cursor pagination. A cursor is the ID of an object that marks a position in the list. These steps collect every page.

1. **Choose a page size.** The `limit` parameter sets the number of items per page. Any value from `1` to `1000` is valid, and omitting it gives `20`.

2. **Request the first page without a cursor.**

```bash
curl "https://api.anthropic.com/v1/organizations/workspaces?limit=200" \
    -H 'anthropic-version: 2026-10-21' \
    -H "Authorization: Bearer $ANTHROPIC_API_KEY"
```

3. **Store the Workspaces.** They arrive in `data`, an array of `BetaWorkspace` objects.

4. **Check `has_more`.** A value of `true` means that more results lie in the direction you requested, and `false` means you are done.

5. **Request the next page.** Take `last_id`, the final ID in `data`, and send it as `after_id`. The API returns the page immediately after that object. Here `LAST_ID` holds the `last_id` value from the previous response:

```bash
curl "https://api.anthropic.com/v1/organizations/workspaces?limit=200&after_id=$LAST_ID" \
    -H 'anthropic-version: 2026-10-21' \
    -H "Authorization: Bearer $ANTHROPIC_API_KEY"
```

6. **Repeat steps 3 to 5** until `has_more` is `false`.

Backward paging mirrors this. Send `first_id`, the opening ID in `data`, as `before_id` to get the page immediately before that object. One exception applies: `before_id` isn't accepted together with the `user_profile_ids[]` filter. Both `first_id` and `last_id` are typed as string or null, so client code should handle a null value before using either as a cursor.